**Letting a scheduled task reach more domains**

When a Claude Code cloud scheduled task needs a host that its network policy blocks, you have two choices. **Full** removes the restrictions. **Limited** lets you list hosts in **Allowed domains**, and ticking **Allow package managers** keeps the default allowlist available too. Both options sit under **Network access** in the **Edit cloud environment** dialog for an environment of your own. After **Save changes**, the task's next run follows the updated policy. This route isn't the one to follow if your organization has the unified HIPAA configuration. The feature is in research preview.